Renaming an MCP server in a Claude Managed Agents (beta) agent definition means editing two strings. The server is declared with a `name` in the `mcp_servers` array, and its toolset must refer to it by that same string. In this Python fragment the shared value is `"repo-tools"`:

```python
mcp_servers=[
    {"type": "url", "name": "repo-tools", "url": "https://mcp.example.com/github"},
],
tools=[{"type": "mcp_toolset", "mcp_server_name": "repo-tools"}],
```

The matching field on the `mcp_toolset` entry is `mcp_server_name`.